**Turning Rust methods into MCP tools without hand-written routing**

A developer writing a Model Context Protocol (MCP) server in Rust with `rmcp` does not need to write tool routing by hand. Two annotations cover the job. Each method that should be exposed as a tool gets the `#[tool]` attribute, and the `impl` block holding those methods gets the `#[tool_router]` macro, which produces the routing logic. In the 2026-07-28 Rust weather server tutorial, the annotations sit like this (method body omitted):

```rust
#[tool_router(router = tool_router)]
impl Weather {
    #[tool(
        description = "Get weather alerts for a US state.",
        output_schema = schema_for_output::<Vec<Alert>>()
    )]
    async fn get_alerts(
        &self,
        Parameters(MCPAlertRequest { state }): Parameters<MCPAlertRequest>,
    ) -> Result<CallToolResult, ErrorData> {
        // ...
    }
}
```